A marketing agency's account director likes the idea of charts her team can save and share, but she has watched shared reports pile up before. She asks whether such charts come with tools beyond the one that first saves them.

In the MotherDuck integration in the Claude marketplace, these charts are called Dives: interactive visualizations that let users save answers, share them with a team and keep them current with the latest data. The listing names seven tools for them:

- `get_dive_guide`
- `save_dive`
- `read_dive`
- `update_dive`
- `delete_dive`
- `list_dives`
- `share_dive_data`

Alongside `save_dive`, the set includes `update_dive`, `delete_dive` and `list_dives`, which are the names closest to her concern. Dive tools make up seven of the fifteen tools on the MotherDuck listing.